**Acceptance checklist: bringing a custom eval runner into a hill-climb**

Use this list when an existing runner feeds the claude-api skill's `/claude-api hillclimb` loop, which reruns a fixed eval after each change to an app and reports the results per round.

**If the run directory has a different shape**

The full report viewer, `build-report.mjs`, can display it through a small adapter written per `shared/evals/report/SCHEMA.md`. Expect a few dozen lines in the typical case. This route is a full-viewer feature.

- [ ] The adapter builds `Turn[]` out of the raw content blocks.
- [ ] It derives `RepResult.perf` from `usage`.
- [ ] It declares the metrics.
- [ ] It is passed directly to `render()`.

**Transcripts, each round**

- [ ] Full viewer: one sampled transcript displays as distinct turn cards, not a single block of text.
- [ ] Lite report (`build-report-lite.mjs`): one linked trace file contains a JSON list of `{role, content}` turns.

**The new row, each round**

Repeat the spot-checks from Step 0.5, the loop's prerequisite step, on the status table and on the full viewer's Summary tab where it is in use. Do this before anyone relies on the row.

- [ ] No metric or perf column is missing.
- [ ] Every value is plausible.
- [ ] Every value agrees with what this round changed.

**Signs of a runner bug**

Treat these as defects in the runner rather than as results:

- Cost reads `$0.00`.
- Latency reads `0.0s`.
- Rows lack `usage` or `latency_s`.
- A column did not move the way the change predicts.